Beta features and streaming can be used together from Ruby. For a Claude API request that needs both, the Anthropic Ruby SDK has a separate entry point, and the code that reads the stream stays as it was because the helpers are identical. Instead of `client.messages.stream`, the call is `client.beta.messages.stream(..., betas: [...])`.

```ruby
# stream = client.beta.messages.stream(..., betas: [...])

stream.text.each { |text| print(text) }
puts stream.accumulated_message.usage.output_tokens
```